**`claude purge` and leftover files after uninstalling the Claude Code VS Code extension**

`claude purge` deletes one project's sessions and related local data, and it needs the standalone Claude Code CLI:

```bash
claude purge
```

It is the command to use after uninstalling the VS Code extension, because the uninstall leaves sessions in `~/.claude/projects`. Settings in `~/.claude/settings.json` stay behind as well, and you remove one by deleting its key from that file. The CLI also reads both locations.